Whenever the build pipeline at his game studio finishes, Jonas wants one line of text to land in the engineers' Zoom channel under his own account. Nobody needs to click anything on it.

For this the Zoom Plugin's API Selection Guide recommends the Zoom Team Chat API. It names the API as the choice for sending simple text messages programmatically, for notifications from scripts or CI/CD, and for automating messages that should appear as sent by a specific user. The condition is that interactive components such as buttons and forms aren't needed, and Jonas's one-line notice meets it. The result looks like the guide's CI/CD example:

```
User: "Build #123 completed successfully"
```

If he later wants a button on that message, he would need the Chatbot API instead.